**An upgraded project has a separate ID**

An upgraded project, created when a classic claude.ai project moves to the new projects experience, is identified by its own ID rather than the classic project's `claude_proj_` ID. New work runs in the upgraded project from then on. Since a project's tags count only for usage inside that project, a Claude Enterprise system that sets project tags through the beta Admin API needs to plan for the second ID.